Six scripts write restocking reports for a vending-machine operator, each creating its Amazon Bedrock client for Claude with empty parentheses. The engineer moving them to the `anthropic` Python SDK 1.x needs to know which ones will crash after release.

On 1.x, `AnthropicBedrock()` and `AsyncAnthropicBedrock()` raise `ValueError` at construction when no AWS region is configured. An empty call is not automatically broken, though, since the region may come from outside the code. For every construction lacking `aws_region=`, the engineer checks where the deployment could provide one:

- env files
- Dockerfiles
- deployment manifests
- AWS profile config

A script whose deployment demonstrably supplies a region stays as it is. A script with no such setting needs `aws_region=` or `AWS_REGION`. When the repository does not settle the question, the engineer lists that call as needing a region and does not invent one.